**Q: So I can just connect Claude to our data warehouse, let the agents run, and self-service analytics is solved, yes?**

Anthropic warns against expecting that. Its June 3, 2026 article "How Anthropic enables self-service data analytics with Claude" does say that large language models (LLMs) provide an additional path to self-service analytics, one that avoids the problems of traditional approaches such as wide denormalized tables and ringfenced environments. But it cautions that pointing Claude at a warehouse and letting agents execute "can create a false sense of precision." The reason given is that this setup separates stakeholders from the underlying infrastructure, documentation and expertise that previously steered them toward carefully curated datasets.